Where prompts and responses are kept doesn't depend on whether an AI security server is checking them: the Claude product that a member uses stores them according to its own data retention rules in either case. The checking layer adds no further copy of that content. It retains just the organization's hook configuration and activity metadata such as request identifiers, timestamps and verdicts. That layer is the Inference hooks system for Claude Enterprise.